Stating its own name and version is something a Model Context Protocol (MCP) 2026-07-28 client SHOULD do on each request, except when it has been specifically configured otherwise. The value is an `Implementation` object placed in the request's `_meta` metadata under `io.modelcontextprotocol/clientInfo`, a field that is not required. A client may also tell the server the lowest log level to emit for one particular request. That setting is a `LoggingLevel` value under the optional key `io.modelcontextprotocol/logLevel`, and the logging utility it relates to is marked deprecated.